**One service without thinking, one with a budget, both moving to Claude Sonnet 5.6**

Picture two Messages API services on Claude Haiku 4.5: one never used thinking, and the other set a thinking budget. For Claude Sonnet 5.6, the first needs a higher output limit and adaptive thinking at the `low` level, a change that applies to no-thinking code from every starting model. The second gives up its budget, as budgeted code from Claude Sonnet 4.6, Claude Sonnet 4.5, and Claude Sonnet 4 also does. Both services end up with the same control, the effort level in `output_config.effort`.